A developer building a recipe-planning app wants Claude's stored data encrypted with a key from his company's AWS account. He opens the general AWS KMS setup instructions, then notices that his Claude Console sidebar reads **Account managed by AWS** and wonders whether he is in the right place.

That label points him elsewhere. Customer-managed encryption keys (CMEK), the feature in which Anthropic encrypts certain data at rest using a key the customer holds, have two setup paths that involve AWS. The general AWS KMS setup serves Claude Platform and Claude Enterprise. Claude Platform on AWS also uses AWS KMS keys, but it has separate instructions, meant for organizations whose sidebar shows **Account managed by AWS**. He should keep AWS KMS as the key service, switch to the Claude Platform on AWS instructions, and have someone with the Admin role carry them out.